**Q: I heard one of the people behind Gambit Robotics, the AI cooking device company, also started MongoDB. Is that right?**

Yes. Eliot Horowitz, who co-founded Gambit Robotics, is the founder and former CTO of MongoDB, and Anthropic's case study on Gambit also names him as the CEO of Viam. He started Gambit with Nicole Maffeo in January 2025. Maffeo's background spans finance, computer vision and ML (machine learning) infrastructure at Google AI research. Their company builds a kitchen device, powered by Claude, that coaches home cooks through recipes in real time using a camera, thermal sensors and voice.